A data engineer named Tomas keeps copying query results from a warehouse into his terminal by hand. He wonders whether a Claude Code plugin could reach the database directly, and whether teammates could get the same setup without extra steps.

The mcp-integration skill in the plugin-dev toolkit points to the Model Context Protocol (MCP). According to the skill, MCP gives Claude Code plugins structured tool access, so that the capabilities of an external service appear as tools within Claude Code. It lists four key capabilities: connecting to external services such as databases, APIs and file systems; providing 10+ related tools from a single service; handling OAuth and complex authentication flows; and bundling MCP servers with plugins for automatic setup. The first covers Tomas's database, and the last covers his teammates, since the server comes bundled with the plugin.